At a university library, Tomás looks after an MCP server that answers catalogue questions using the client's model. It allows one lookup and then expects an answer, so it breaks whenever the model asks for a second search.

Model Context Protocol sampling with tools handles this as a multi-turn loop. After receiving tool use requests from the LLM, the server typically:

1. Executes the requested tool uses.
2. Sends a new `sampling/createMessage` request with the tool results appended.
3. Receives the LLM's response, which might contain new tool uses.
4. Repeats as many times as needed.

Tomás replaces his single pass with this cycle, sending requests only to clients that declared `sampling.tools`. Sampling is deprecated as of protocol version `2026-07-28`, so new implementations SHOULD NOT adopt it, and his server SHOULD migrate to LLM provider APIs directly.